A radio station's engineer pastes a file-renaming command from a chat app and asks the archive agent to run it. She normally gets asked to approve each shell command. This time the call is refused outright, and she never sees a prompt.

The agent runs on self-hosted Claude Managed Agents with the `always_ask` permission policy on `bash`. Under that policy, a denial without a prompt points to invisible or control characters in the command. Some of those characters can hide text, so the server denies the call. Pasted non-breaking spaces and Windows line endings are the likely culprits, and a pasted command fits the first.

The fix is in how the command is written. She should have the agent write any invisible or control characters as escape sequences instead of placing them in the command directly.